**How to turn on the connector domain restriction in Claude Enterprise**

The setting "Restrict verified-domain connectors to your enterprise" blocks Claude accounts outside your Enterprise organization from connecting supported services, such as Gmail or Slack, with an email address on one of your verified domains.

**Before you start**

- Confirm that your organization is on the Claude Enterprise plan.
- Check your role. The setting is available to Owners, Primary Owners, and custom roles whose Identity & Access permission is set to Manage.
- Verify your domain first. The organization needs at least one verified domain before the setting can be turned on.
- Work at the parent organization level. The setting is managed there, covers your entire Enterprise, and applies to all child organizations.

**Steps**

1. Scroll to the section named Connector domain restriction.
2. Toggle on "Restrict verified-domain connectors to your enterprise."

**What changes afterward**

Only new connection attempts are checked. If someone linked a work Slack account on your verified domain to a personal Claude account last month, that link stays connected after you flip the toggle, because the restriction doesn't disconnect anything that already exists. A new attempt to link a work account from a Claude account outside the Enterprise is the case that gets blocked, provided that the service shares the account's identity with Claude.

**Reversing the decision**

You can turn the setting off at any time. It is separate from domain capture, which can't be reversed once it is enabled.